Outcomes pair a goal with a checking process in Claude Managed Agents. The goal is a target result for one session. The checking process depends on a rubric, which a separate grader applies to the agent's work. The grader is distinct from the agent doing the task, and the checking continues until the target has been met.